Someone has to send a real tool call before an engineer can confirm that a Claude Enterprise MCP tunnel on Docker Compose has the correct domain and certificate. A `relay authenticated` line in the tunnel client's log shows only that Anthropic accepted the connect token. The tool call comes from a member of the organization, in three moves: find the MCP server's custom connector in the member's connector settings in claude.ai, click **Connect** to sign in, and ask Claude to use a tool from that connector.